The Jedox plugin in the Claude marketplace comes with three tools. Their names are `create_trial`, `gateway_status` and `get_trial`. Jedox is AI-driven software for FP&A (financial planning and analysis) and performance management, and these three tools are what its listing shows for the connection between Claude and that software.